`POST /v1/oauth/token` is the Claude Platform endpoint that performs the token exchange in Workload Identity Federation (WIF). A workload sends it the OIDC JWT issued by its identity provider and receives a short-lived Anthropic token in return. The request body is JSON and follows the `jwt-bearer` grant defined in RFC 7523. Applications that use the Anthropic SDK do not need to assemble the call by hand, because the SDK constructs it from environment variables.